The user profile ID stays on a customer's requests even after a platform stops serving them under Enterprise Frontier Safeguards (EFS) on Claude Platform. What changes is the workspace that the requests pass through. A customer headed for zero data retention (ZDR) is routed to the workspace for ZDR traffic, provided the rules for stopping ZDR don't apply. The ordinary destination for traffic leaving EFS is the workspace without EFS.